To expose a hand-picked set of skills spread over several library subdirectories, a Claude Code marketplace entry for a skill-bundle plugin can use paths that reach more than one level down:

```json
["./libA/skill-1", "./libB/skill-2"]
```

Every such path resolves against `source.path` and identifies a directory holding a `SKILL.md` file. These paths are the values of the entry's `skills` array, as documented in anthropics/claude-plugins-official.